Polling a Claude Managed Agents session and recovering its history after a dropped stream both come down to walking through the session's recorded events. The Claude PHP SDK covers the two jobs with a single expression, `$client->beta->sessions->events->list($session->id)->pagingEachItem()`, which yields events individually. Only the loop body differs: a poller might print `{$event->type}: {$event->id}`, while reconnect code records each ID.

```php
$seenEventIds = [];
foreach ($client->beta->sessions->events->list($session->id)->pagingEachItem() as $event) {
    $seenEventIds[$event->id] = true;
}
```